**Raising effort comes before prompt workarounds**

`high` and `xhigh` are the effort levels to move to when Claude Sonnet 5 reasons too shallowly on complex problems, including hard workloads that under-think at `medium`. Effort is the parameter that tunes intelligence versus token spend, and raising it is preferred over prompting around the problem. When latency forces effort to remain at `low`, targeted guidance can be added instead:

```text
This task involves multistep reasoning. Think carefully through the problem before responding.
```